**Q: I'm new to building on the Claude API. Is there something in Claude Code that knows the API, or do I paste reference docs in myself?**

Claude Code includes a bundled skill for this, `/claude-api`. A bundled skill is a set of instructions that comes with Claude Code. This one loads reference material for the Claude API and for Managed Agents, matched to your project's language.

You often don't need to call it, because Claude activates it automatically when your code imports `anthropic` or `@anthropic-ai/sdk`.

The skill also has workflows, which you start by typing a subcommand after the skill name at the Claude Code prompt. This one updates existing Claude API code to a newer model:

```text
/claude-api migrate
```

Subcommands differ in the minimum Claude Code version that they need.